**In a big latency comparison for a Claude workload, how do I pin down when one version is really faster, and when can I throw a configuration out early?**

One decision rule covers both, and you write it before the first comparison. In a measured latency search on an eval, the rule for what counts as a difference in seconds names the test you will use to compare two versions.

The same rule sets terms for the quick first pass over the configurations (combinations of model, effort and thinking). It states which subset of tasks that pass uses, and how far under the quality bar a configuration must fall to be dropped. An example margin is the quality noise plus a few points.